`dmPolicy` is the Claude Code Discord plugin's setting for direct messages from senders who are not on the allowlist. It is changed with `/discord:access policy <value>`:

```
/discord:access policy allowlist
```

There are three values. `pairing`, the default, replies with a pairing code and drops the message. `allowlist` drops the message silently with no reply, and is meant for when everyone who needs access is already listed or when pairing replies would attract spam. `disabled` drops everything, allowlisted users and guild channels included.